Rhizome AI, a plugin in the Claude Marketplace for health authority questions, provides ten tools according to its listing. Their names are `rhizome_conversation_message`, `rhizome_conversation_wait`, `rhizome_conversation_read`, `rhizome_conversation_list`, `get_rhizome_conversation`, `rhizome_document_read`, `rhizome_search`, `rhizome_dataset_list`, `rhizome_conversation_display` and `rhizome_conversation_stop`. Nine of the names begin with `rhizome_`, and `get_rhizome_conversation` is the one that does not.